Out of 100 requests to a Claude application, a developer might care about the one in the middle, the ten slowest, or the single slowest. Each concern has a latency percentile. The middle request, with half faster and half slower, is the median or typical request, written p50. The slowest 1 in 10 corresponds to p90, and the slowest 1 in 100 to p99, which takes many tasks to measure reliably.